A copy editor at a fitness app company wants every prompt to match the brand's upbeat voice. She proposes replacing the first lines of the workout-plan builder's system prompt with "Be a self-starter!" The builder runs unattended on Claude Fable 5.1.

Those lines are the opening of the recommended autonomy block, a system prompt addition that discourages Claude Fable 5.1 from ending its turn before long work is finished:

```text
You are operating autonomously. The user is not watching in real time and cannot answer questions mid-task, so asking 'Want me to…?' or 'Shall I…?' will block the work.
```

Much of the block's effect comes from this opening, which informs the model that nobody is watching. The slogan drops that information. The developer should turn down the edit and leave the opening worded exactly as shown.